PgBouncer's `SHUTDOWN` command stops a PgBouncer that you run yourself. After you set `pool_mode` to `session` for self-hosted Claude Managed Agents, stopping it that way and starting it again reconnects the servers. If you reload PgBouncer instead, or your provider manages it, restart the servers right after the change.

On Kubernetes:

```bash
kubectl -n cma-server rollout restart deployment -l anthropic.com/role=server
```

On Docker Compose, from the running stack's directory:

```bash
docker compose restart cma-server
```

Release 0.15.0 and earlier name that Compose service `cma-onprem`.